**`CLAUDE_CODE_DISABLE_BG_SHELL_PRESSURE_REAP`**

`CLAUDE_CODE_DISABLE_BG_SHELL_PRESSURE_REAP`, set to `1`, turns off memory-pressure stops in Claude Code:

```bash
export CLAUDE_CODE_DISABLE_BG_SHELL_PRESSURE_REAP=1
```

Without it, Claude Code on macOS and Linux stops your running background tasks when the operating system reports critical memory pressure. The stop happens only if the session has been idle for at least 30 minutes and no turn or subagent is running. The debug log records why tasks were stopped, or why a pressure event left them running.